Students using a chess study app would learn more if they could see the strategic outline behind each generated training program. The app's fast model gets that outline from a stronger model, but all the developer finds in the response is an unreadable string.

The app uses the Messages API advisor tool (beta header `advisor-tool-2026-03-01`) with `claude-opus-5-6` as the advisor, the model that the executor consults, and that advisor returns encrypted advice. Displaying the outline requires a plaintext advisor that the executor accepts. With a `claude-sonnet-5` executor, `claude-opus-4-8` works:

```json
{"type": "advisor_20260301", "name": "advisor", "model": "claude-opus-4-8"}
```

The `advisor_tool_result` block then holds an `advisor_result` with the advice in `text`, ready to display. This route isn't open for every executor, because some accept only advisors that return encrypted advice. The developer should check the valid pairs again before changing the executor model.